`lifecycle`, nested inside a Terraform `removed` block, carries the `destroy = false` line that keeps a Slack channel in Claude Tag when Terraform stops managing it. The `removed` block takes the place of the channel's resource block, and its `from` argument gives that resource's address:

```hcl
removed {
  from = anthropic_beta_claude_tag_slack_channel.incidents

  lifecycle {
    destroy = false
  }
}
```

The change takes effect once you run `terraform apply`. The Claude Tag API is in beta, and only Claude Enterprise organizations can use it.